**My team needs to split the text editor tool integration into tickets. What are the pieces of work on our side?**

Plan for four. The Claude API's text editor tool runs in your environment, so each piece is application code.

1. **Initialize the editor implementation.** Write helpers that read, write and modify files, and consider a backup feature.
2. **Handle editor tool calls.** One function takes a call from Claude and acts on its command type: `view`, `str_replace`, `create` or `insert`.
3. **Implement security measures.** These cover path validation against directory traversal, backups before changes, graceful error handling and permissions checks.
4. **Process Claude's responses.** Extract the `tool_use` blocks (Claude's tool calls), run each through the handler, and return the outcome as a `tool_result`.

No ticket is needed for an input schema, because it is built into Claude's model.